Three mornings in a row, an administrator at a courier-uniform supplier has clicked **Resume** on the same invoice-chasing agent, and each time it has ended up paused again. She suspects that the button on their self-hosted Managed Agents server is broken.

The button works. The cause is risk detection, which reviews agent sessions in checks and can pause agents automatically according to a rule. If a resumed agent still meets the rule for pausing agents automatically, the next check can pause it again. The thing to examine is that rule and why this agent continues to meet it.

Only an administrator can resume an agent that risk detection or an administrator paused, so other team members have to ask one each time the pause returns.